**Fork pull requests and GitHub triggers**

The GitHub trigger of a Claude Code cloud scheduled task (formerly a routine, currently in research preview) does not start sessions for pull requests that come from forks. Claude Code skips the event, and the task's **History** list, which shows past runs on its detail page, carries no entry for it. A task configured for Pull request events therefore gives no visible sign in **History** that a fork's PR was passed over.